Booking a meeting after checking availability, keeping a to-do list, organizing an inbox with labels, finding and reading messages, and replying or sending mail on someone's behalf are all jobs that Claude can do in a Titan business email account. Availability is determined by the user's Titan plan, which differs from one provider to another. These capabilities are what the Claude marketplace listing for the Titan Email plugin attributes to its integration, Titan MCP.